The Legal Builder Hub cold-start-interview skill (anthropics/claude-for-legal) sets default freshness-reminder thresholds, meaning the maximum age of a community skill's bundled reference material before a reminder to verify it. Regulatory content gets 6 months, because regulators update frequently and enforcement priorities shift. Procedural content gets 12 months, since court rules and procedures change more slowly. Stylistic content, meaning house style and formatting templates, gets 24 months. Unknown content gets 3 months, because a skill that doesn't declare freshness is treated cautiously.